**Q: I work at a bank and keep seeing "FSIG" come up in Model Context Protocol discussions. What is it, and who is it for?**

FSIG stands for the Financial Services Interest Group, an Interest Group within the Model Context Protocol (MCP) community. Its participants come from regulated financial institutions, and they meet around three activities. They identify problems with MCP adoption and interoperability that several institutions share. They swap experience from their own implementations. And they link those needs to capabilities the protocol already has and to work already under way elsewhere in the community. If your bank is adopting MCP and suspects other institutions face the same obstacles, this is the group built for that conversation.